Within a group chat, the iMessage channel plugin for Claude Code can limit who is able to trigger the assistant. Listing senders in the group's entry in `access.json` restricts triggers to those people. Listing nobody opens triggering to every member, subject to the group's `requireMention` setting, which when `true` demands a mention-pattern match. The array that holds these senders is the group-level `allowFrom`.

```jsonc
"iMessage;+;chat123456789012345678": {
  "requireMention": true,
  // Restrict triggers to these senders. Empty = any member (subject to requireMention).
  "allowFrom": []
}
```